**What does the Vanta connector plugin in the Claude marketplace actually do? And will everyone on my team see the same tools?**

The Vanta connector plugin, listed in the Claude marketplace on claude.com, lets you read from your trust management program in Vanta and also manage it. So it covers both looking things up and making changes.

Your teammates won't necessarily see the same tools. Two conditions decide which tools are available: the features that the connected organization has enabled in Vanta, and the permissions of the user. Two people in one organization can therefore end up with different tools if their permissions differ, and two organizations can differ because they have different features switched on.